**What Only allowed accounts can be linked does not control**

The **Only allowed accounts can be linked** setting, on the Git providers page for Claude Team and Enterprise plans, governs which GitHub accounts get linked. Linking is what lets Claude act on an account's repositories as the Claude GitHub App, for features such as Code Review and Claude Tag. The setting leaves members able to connect GitHub to Claude, and their own Claude Code cloud sessions use each member's GitHub access. Administrators shouldn't rely on it to limit the repositories those sessions reach.